Pressing a button in an indie game studio's bug board forwards an instruction to a running Claude session. The developer would like that hand-off to appear as part of the button's own recorded step, so that one view covers both.

Session events go through the beta namespace of the Anthropic TypeScript SDK, as `client.beta.sessions.events.send`. Awaiting that call inside an OpenTelemetry `startActiveSpan` callback nests it under the application's span, a timed record of one operation:

```typescript
const tracer = trace.getTracer("my-service");

await tracer.startActiveSpan("summarize_issues", async (span) => {
  try {
    await client.beta.sessions.events.send(session.id, {
      events: [{ type: "user.message", content: [{ type: "text", text: "Summarize the open issues" }] }],
    });
  } finally {
    span.end();
  }
});
```

The first argument is the ID of the existing session, and the second carries an `events` array holding one `user.message` event with text content. The board's span then contains the SDK span, which contains the API span.